**Q: I'm writing a parser for computer actions coming out of Claude's Messages API. Am I right that a screenshot call and a scroll call have the same outer structure?**

Yes. Computer toolset tool-use blocks in the Claude Messages API, including `ComputerScreenshotToolUseBlock` and `ComputerScrollToolUseBlock`, share one shape with six fields:

- `type`, always `"tool_use"`
- `id`, a string matching `^[a-zA-Z0-9_-]+$`
- `caller`, which records who invoked the call
- `input`, whose contents depend on the action
- `name`, the action itself, such as `"screenshot"` or `"scroll"`
- `toolset_name`, which is `"computer"`

Of these, `name` and `input` are what define the action. A parser can check that `toolset_name` is `"computer"`, branch on `name`, and then read `input` as the matching type, for example `ComputerScrollInput` when `name` is `"scroll"`.